**`invalid_request_error` on a zero-token request. Where do I start looking?**

*First week with the Claude API. I set `max_tokens` to 0 to fill the prompt cache early, and the call was refused.*

A `max_tokens: 0` request is the right tool for pre-warming: it runs prefill, writes the cache and returns `content: []`. It is rejected, though, when combined with any of these:

- `stream: true`
- `thinking.type: "enabled"` (extended thinking)
- `output_config.format`
- `tool_choice` of `{"type":"tool"}` or `{"type":"any"}`
- placement inside a Message Batches request

Check your call against each line, since a single match is enough to produce `invalid_request_error`. Remove only the offending parts. If your real traffic uses adaptive thinking, keep its `thinking` and `effort` values in the pre-warm, or you can write an entry that traffic never hits.